`--post` is a flag of Claude Code's `/code-review` command that requires v2.1.227 or later. It applies to an `ultra` review, the deeper review called ultrareview that runs in the cloud, when the target is a pull request on `github.com`. With the flag, the launch dialog opens with posting the finished findings to the PR already selected. Ultrareview requires authentication with a claude.ai account, among other requirements. For pull request 1234:

```text
/code-review ultra --post 1234
```